**Walkthrough: an invite sent to the wrong address in Claude Enterprise**

An administrator of a Claude Enterprise (claude.ai) organization mistypes a new hire's email address, and the invitation goes out. The user management endpoints of Anthropic's Admin API can fix this from a terminal. These endpoints cover people administration in general: listing members and finding them by email, changing roles, removing members, signing them out everywhere without removal (in beta), handling invites, managing groups and their membership, and reading custom roles.

**1. Prepare the credentials.** Claude Enterprise organizations call these endpoints with an Enterprise Admin API key, and the key's scope has to match the request. Reading invites takes `read:members`. Creating or withdrawing one takes `write:members`. With cURL, the key travels in `x-api-key`, next to an `anthropic-version` header. Below, `ANTHROPIC_VERSION` holds the API version you target and `INVITE_ID` the invite's ID.

**2. Find the invite.** List the invites, then check the status of the one in question.

```bash
curl "https://api.anthropic.com/v1/organizations/invites" \
  -H "x-api-key: $ANTHROPIC_API_KEY" \
  -H "anthropic-version: $ANTHROPIC_VERSION"

curl "https://api.anthropic.com/v1/organizations/invites/$INVITE_ID" \
  -H "x-api-key: $ANTHROPIC_API_KEY" \
  -H "anthropic-version: $ANTHROPIC_VERSION"
```

**3. Withdraw it.** Withdrawal applies to an invitation that has not yet been accepted.

```bash
curl -X DELETE "https://api.anthropic.com/v1/organizations/invites/$INVITE_ID" \
  -H "x-api-key: $ANTHROPIC_API_KEY" \
  -H "anthropic-version: $ANTHROPIC_VERSION"
```

**4. Invite the right person.** Send `POST /v1/organizations/invites` for the correct address. Steps 3 and 4 use `DELETE` and `POST`, so a key holding only `read:members` covers step 2 and nothing further.